# A brewery's inventory server that launches a helper script

The inventory server at a small brewery is written in Rust. To get tasting notes from Claude, it starts a script in another language as a child process, waits for it to exit and parses whatever was printed. The owner's nephew, who maintains it, wants the call inside the server itself.

Anthropic publishes a Rust library for the Claude API, and one command brings it into the project:

```bash
cargo add anthropic
```

The Anthropic Rust SDK is async, so a call to Claude is awaited in the server's own code. Every request and every response has a Rust type, which replaces the parsing of printed output. The project also needs the Tokio runtime and Rust 1.94.1 or later. Because the SDK is in beta, minor releases before version 1.0 can include breaking changes.